**Dynamic workflows, workflows and workflow runs**

Dynamic workflows is a Claude Managed Agents (beta) feature that lets an agent write a workflow. A workflow is a program that runs many agents in phases and combines what they return. The server executes that program in the background, and each execution is called a workflow run. Because the server does the executing, the agent that wrote the workflow is free to continue with other work or to end its turn while the run proceeds.